**Troubleshooting: an MCP cart is invisible in a new chat, or a second cart cannot be created**

**Symptoms.** A user builds a cart through a Model Context Protocol (MCP) server, opens a new conversation, and the cart is not there. Alternatively, the user wants two carts side by side, and the server offers only one.

**Cause.** The server scopes the cart to the session. SEP-2567 (Final, Standards Track, created 2026-03-11) describes both limits of that design:

- Session state is not addressable from outside the session that created it. The cart has no identifier, so a new conversation, a different agent or a colleague has nothing to refer to it by.
- Session state has a cardinality of exactly one per session. Two carts are impossible, and so is having none.

**Fix.** Replace the implicit cart with an explicit state handle, meaning an identifier that a creation tool returns and that later calls accept as a parameter. A `create_basket` tool returns a `basket_id`, and other tools take it:

```jsonc
// → tools/call
{ "name": "checkout",
  "arguments": { "basket_id": "bsk_a1b2c3" } }
```

The ID `bsk_a1b2c3` can now be passed to a new conversation, to another agent or to a colleague. Each cart has its own name, so the count is no longer tied to a session.

**Caution.** The client holds only a name, while the server owns the state and checks authorization on every call. For an in-progress cart the server may also set a limited lifetime or limit discoverability to the principal that created it, so an ID is usable only within those limits.